Wanting to try a second approach to a parser, Aiko runs `/branch` in Claude Code, which gives her a new session. Seconds later she opens `/rewind` to restore the code to an earlier point, and she gets this reply:

```
The file backups are still being copied. Nothing was changed. Try again in a moment.
```

She worries that branching lost her history. The cause is timing: when you restore code soon after `/branch`, Claude Code can still be copying the file backups to the new session. As the message says, nothing was changed by the attempt. Aiko waits a moment, runs `/rewind` again, and selects the same point that she chose the first time.